**Linking Azure sub, internal use only. Access verified, then “No Claude usage found in Microsoft Foundry for this subscription”. Fix?**

First confirm that this is the Azure subscription in which you use Claude. Then see whether a Claude model is deployed in it. With no deployment there, deploy a Claude model and link the subscription again in Anthropic's Verification Portal. If a model is already deployed, contact your account team.

Leave the access setup in Azure untouched throughout, as it has already been verified. These steps suit your internal-use case. A company whose own customers use Claude through its product shouldn't link again and should go to its account team.